**Q: We hooked Slack and our database up to Claude Code through MCP. A teammate says skills are redundant now that we have those. Is she right?**

They aren't redundant; the two solve different problems and work well together. MCP, the protocol that connects Claude to external services, supplies the tools for Slack and your database. A skill, which is reusable knowledge or a workflow, teaches Claude how to use those tools effectively.

For the database, a skill might hold your team's schema and query patterns. For Slack, you could write a `/post-to-slack` workflow containing your team's message formatting rules and trigger it by typing that command. The MCP servers still handle the connection and authentication in both cases.